# Comparison: threshold compaction in a plain conversation and in a message thread

The `compact_20260112` edit (beta) tells the Claude Messages API to summarize older context into a `compaction` block when input tokens reach a trigger. It behaves differently when you resend the message list yourself and when you use a message thread, an append-only conversation continued from stored responses.

| Question | Plain conversation | Message thread |
|---|---|---|
| Beta headers | `compact-2026-01-12` | `compact-2026-01-12` and `message-threads-2026-08-12` |
| Accepted edit | `{"type": "compact_20260112"}` is enough | Only with `pause_after_compaction: true` and no `instructions`; `trigger` is allowed; anything else returns a 400 error |
| After the summary | Append the response content and carry on | Start a new thread from the summary |

**Plain conversation.** The block goes back in an assistant message, and it can carry a prompt caching breakpoint so that the summarized content is cached:

```json
{"type": "compaction", "content": "[summary text]", "cache_control": {"type": "ephemeral"}}
```

**Message thread.** The accepted form is offered on the Claude API, Claude Platform on AWS, and Claude in Microsoft Foundry. The edit and both headers are fixed fields: send them from the create request onward, on every request, with identical values including `trigger`. Until the trigger is reached, nothing about the thread changes.

Two properties rule out carrying on in place. Earlier turns can't be swapped for a summary because the thread only grows, and the response holding the block isn't stored, so it can't be appended and continued. Async tools add a caveat: if a tool call is still running, the replacement thread can't accept the results it delivers later.